**`org_cowork_agent_enabled` and `org_cowork_agent_disabled`**

`org_cowork_agent_enabled` and `org_cowork_agent_disabled` are activity types in the Claude API's compliance activities feed, `GET /v1/compliance/activities`. The first, an `OrgCoworkAgentEnabled` object, records that the organization's Cowork Agent was enabled. The second, an `OrgCoworkAgentDisabled` object, records that it was disabled. Both types define `previous_value` and `current_value`, which are optional fields that hold a boolean or null.